**Q: My Claude Enterprise MCP tunnel logs show `relay authenticated` after I put it behind a forward proxy. That proves traffic goes through the proxy, right?**

It doesn't. The `relay authenticated` log line shows that Anthropic accepted the tunnel client's connect token, and a direct connection produces it too. A tunnel client that lacks the forward proxy's address connects straight to Anthropic and passes the standard connection checks.

The problem surfaces later: once the egress policy or your network team shuts the direct route, that client loses its connection. To learn which path the client really takes, run the tunnel client's `doctor` command, and leave the direct route open until that check passes.